A pharmacist-turned-founder is asked to check the test questions for a study-flashcard generator. The developer sent her five samples, each cut to one line, and she replied, "Looks okay? What am I checking?"

The Claude API eval workflow handles this with an inputs review page, a custom static HTML page separate from `report.html`. It shows every input rather than a sample, and each appears in full with its id and its tags. The page also prints the question that the reviewer is answering, such as whether these cases represent what students really ask, and tells her how to respond: in chat, by case id. She can then name the id of a case she considers off topic, and the developer knows exactly which input she means. If this review comes before anything else, the developer creates the flow directory to hold the page.